Simplifying procurement and consolidating AI spend are the two stated purposes behind letting organizations put part of their existing Anthropic commitment toward third-party tools. The solutions bought this way come from Anthropic's own customers and are powered by Claude. The place where enterprise customers find these tools and make such purchases is the Claude Marketplace.